**Stopping every background subagent in a Claude Code session**

To halt all running background subagents in a Claude Code session, press Ctrl+X Ctrl+K, then press it again within 3 seconds as confirmation. An open permission prompt from a background subagent does not block the shortcut. There is a second effect: artifact auto-replies stay off for the remainder of the session. The `Chat` context action bound to this shortcut is `chat:killAgents`.